Approvals and invoices in Mitratech TeamConnect can be handled from Claude through five named tools. Approval requests are covered by `get_approval_request` and `list_approval_requests`, while `get_timekeeper_rates`, `invoice_review_bundle` and `get_invoice_line_items` relate to invoice work. The five tools come with the Mitratech Legal plugin, which is listed in the Claude marketplace and powered by ARIES™.